**The one line that tells the workflow which cloud to call**

Diego, a backend developer, has finished the Azure-side work for his repository and is now looking at the workflow file, unsure how to point Claude at Microsoft's cloud.

The Claude Code GitHub Action selects its cloud provider through a single input in the `with:` block of the `anthropics/claude-code-action` step. Diego needs the Microsoft Foundry one:

```yaml
with:
  use_foundry: "true"
```

Each supported provider has its own input:

| Provider | Input |
| - | - |
| Amazon Bedrock | `use_bedrock: "true"` |
| Google Cloud's Agent Platform | `use_vertex: "true"` |
| Microsoft Foundry | `use_foundry: "true"` |

The Google input is named `use_vertex`, although the provider is called Agent Platform. By default the action calls the Claude API. The input works together with the cloud-side configuration that trusts the workflow's OpenID Connect (OIDC) token.